Bucket activated, ID correct, review setting disabled in the request body: a developer at a concert-ticketing company has checked everything in the code, and linking the workspace to the firm's Amazon S3 bucket still fails.

Some refusals come from permissions or policy. When the Admin API attaches customer-owned storage under Enterprise Frontier Safeguards (EFS, a beta), `error.details.error_code` tells two such cases apart:

- `approval_required`: the organization lacks Anthropic's approval to turn off Anthropic Human Review, the review of workspace data by Anthropic's team. EFS needs that review off.
- `workspace_policy_violation`: the organization's own policy refuses the request. One example is a policy that requires Anthropic Human Review.

The first code points to an approval from Anthropic, the second to a rule inside the organization. Unless the error's `message` lists changes that were saved, a request failing with either code has changed nothing.